Agent Skills, Anthropic's reusable capabilities for Claude made from files and folders, are available in three ways. Claude comes with built-in skills for common workflows. Users can add their organization's procedures as skills, which Anthropic says gives everyone consistent results. Users can also build their own skills from scratch to match how they personally work.